Express authorization from Anthropic is the only way for an organization under legacy zero data retention (Legacy ZDR) to run Claude Fable 5.2 or Claude Mythos 5.2. Without that authorization, neither model is available under Legacy ZDR. Both models come with a data retention requirement of 30 days, and Anthropic classifies the pair as Covered Models.